**Why a stdio MCP server misses variables set in the shell**

A server run over stdio, spawned as a subprocess by its client, doesn't read the shell's environment, so values must be passed in explicitly. For the Claude Managed Agents TypeScript MCP server quickstart in anthropics/claude-quickstarts, Claude Desktop supplies them through the `env` block of its config. Claude Code supplies them through the `--env-file` path given at registration:

```bash
claude mcp add managed-agents -- bun --env-file="$PWD/.env" run "$PWD/src/server.ts"
```

A missing Desktop env block, or with Claude Code a path that needs checking, sits behind the message `CLAUDE_ENVIRONMENT_ID is required`.